Normalized form is how the Claude Admin API (beta) stores every range on an organization's IP allowlist. The entry `203.0.113.5/24` is held as `203.0.113.0/24`, the bare address `203.0.113.5` as `203.0.113.5/32`, and `2001:DB8:0:0::/48` as `2001:db8::/48`. A system that checks its own copy against the stored list should expect these rewritten values. The list's `ip_ranges_version` is determined by the ranges alone, so two identical lists share a version whether the allowlist is on or off.